Two import paths supply the types for a TypeScript hook around Claude's browser calls. The call context type, `BetaToolsetCallContext`, is in `@anthropic-ai/sdk/helpers/beta/toolsets`. The types for a member's name and input, `BetaBrowserMemberName` and `BetaBrowserMemberInput`, are in `@anthropic-ai/sdk/resources/beta`. They annotate the `execute` override inside your beta browser toolset driver subclass:

```typescript
protected override async execute(
  ctx: BetaToolsetCallContext,
  name: BetaBrowserMemberName,
  input: BetaBrowserMemberInput
) {
  const callId = ctx.toolUse?.id ?? "-";
  console.log(`${callId} ${name}`);
  return await super.execute(ctx, name, input);
}
```

Members (browser operations) that the driver can't serve need disabling in `configs` once this override exists.